A product lead worries about losing her top candidate to another company whose salary figure is higher. Her own offer also includes shares and a bonus on signing, but her draft mentions only the salary prominently.

The `/draft-offer` skill in Anthropic's HR plugin, from the `knowledge-work-plugins` repository, addresses this in its first tip: "Include total comp". The skill's stated reason is that "Candidates compare total compensation, not just base." An offer that shows only base salary leaves out parts of what the candidate is weighing. To follow the advice, she gives the command her base salary, equity and signing bonus figures. The template's Compensation Package table lists each component, including a target bonus if applicable, and ends with a row named Total First-Year Comp.